An office coordinator asks the company's IT contractor for a small tool that shows staff their Zoom audio conference information. The contractor has to decide which permission the tool should request.

Zoom groups this under PAC, and the classic OAuth scopes reference in the partner-built Zoom plugin for Claude (in anthropics/knowledge-work-plugins) lists three PAC scopes, a scope being a named permission granted to an app:

- `pac:read`: "View your audio conference info"
- `pac:read:admin`: "View all users' audio conference info"
- `pac:master`, which has no description in the reference

All three are associated with the same single API, "List a user's PAC accounts". If each employee only needs to see their own information, the wording of `pac:read` matches. If the coordinator wants to look up anyone in the company, `pac:read:admin` is the one described as covering all users.